**Q: User types in the product-legal setup. What are the choices?**

There are three. The cold-start interview of the product-legal plugin, from Anthropic's anthropics/claude-for-legal GitHub repository, asks who will use the plugin day to day and offers these roles:

1. **Lawyer or legal professional**: an attorney, a paralegal, or product-legal ops working under attorney oversight.
2. **Non-lawyer with attorney access**: a PM, founder, business lead or marketing ops person who has an in-house or outside attorney to consult.
3. **Non-lawyer without regular attorney access**: someone handling it themselves.

A paralegal working under attorney oversight therefore picks the first role, while a founder who can call outside counsel picks the second.